**Choosing a key for the session creator**

A service that looks up session creators by email address will miss some user-created Claude Code sessions in self-hosted environments (public beta, Team and Enterprise plans). An address is stored when the session is created only if the credentials behind that request include one, and sessions dispatched from the CLI may come with none. Use `act.sub` or `ccr:account_id` as the identity key. The claims to treat as optional are `act.email` and `account_email`.